Descriptions written for the Claude API tool search tool have two jobs: state clearly what a tool does, and contain the keywords that users choose when they describe their tasks. The search tool lets Claude find deferred tools on demand, and a tool's description is one of the fields it searches. Writing the text is not a one-time step. Developers should monitor which tools Claude discovers and use what they see to refine the descriptions.